**What the Ninout connector is and who can use it**

Ninout is the platform behind three services: Ask One, CREATIVE SURVEY, and Fan Fan Fan. Its official connector, listed in the Claude marketplace, brings form work on that platform into a conversation with Claude. A person using the connector can design a form, build it, publish it, and analyze it by talking to Claude, and at no point needs to open an admin screen. The listing summarizes this as "Design, publish, and analyze forms entirely in chat."

Access has two conditions, and both must be met. The user needs an account with one of the three services (Ask One, CREATIVE SURVEY, or Fan Fan Fan), and also needs a contract for the Ninout MCP option. An account on its own is not enough.

Once those requirements are satisfied, the range of forms Claude can produce is broad, according to the connector's marketplace listing. At the simple end sits a basic contact form. At the complex end are questionnaires that use conditional branching and validation. The listing states that Claude can build forms across that whole span through conversation. It adds that when responses arrive, they can be analyzed in the same chat.